**Passing the wrong kind of ID to a Claude Enterprise plugin endpoint**

Sending a marketplace ID (prefixed `marketplace_`) or a version ID (prefixed `pluginver_`) where the Plugins API expects a plugin ID produces a `400`, since the value does not begin with `plugin_`. A `404` points to a different problem: the prefix is right, but your organization's inventory holds no plugin with that ID. Both status codes are responses to the value supplied as `plugin_id`.